A backend developer's script always grabs the first item of Claude's reply and treats it as the answer. That home-made shortcut is fragile. A response from `client.messages.create` in the Anthropic Python SDK carries a `content` list of blocks, each with a `type`, and the list may begin with a thinking block instead of a text block. The first position therefore isn't guaranteed to hold the answer.

The fix is to select blocks by type rather than by position. The Claude Cookbook vision best-practices notebook (May 8, 2024), whose code uses `claude-opus-5-5`, does it with this helper:

```python
def get_response_text(response):
    # The response may lead with a thinking block, so read text blocks by type, not position.
    return "".join(block.text for block in response.content if block.type == "text")
```

It keeps only the blocks whose `type` is `"text"` and joins their text into one string, whether or not a thinking block comes first.